**Rollout steps for Claude Opus 5.6**

Anthropic's migration checklist for Claude Opus 5.6 ends with one instruction that holds for every starting model: test the migrated Messages API code in a development environment, and only then switch production traffic. A second rollout step concerns volume. On the Claude API, heavy traffic should move to `claude-opus-5-6` gradually instead of all at once. Both steps apply whether the code previously called Claude Opus 5.5, an earlier Opus model, or Claude Sonnet 5 or later.